**Q: Our egress rules on the self-hosted sandbox deny everything by default. Can I skip auditing the MCP servers on the agent?**

Don't skip it. In Claude Managed Agents (beta), the firewall around a self-hosted sandbox limits the sandbox's own traffic, but it does not limit the MCP servers that an agent declares. A deny-by-default rule set therefore tells you nothing about which of those servers the agent can use.

The audit has two places to look. Review the MCP servers declared on the agent, and also review any that your application sets for a particular session. Checking only the agent definition misses the second group.